**Half a JSON object from Claude in the Go SDK**

*Schema set, Go client, response ends mid-object. Sometimes it's empty. Which knob?*

Read the stop reason first. If the response has `stop_reason: "max_tokens"`, the token limit cut off your structured output (Claude's schema-constrained JSON). Retry the request with a higher limit to get the complete result. In Go the setting is `MaxTokens`, as it is in C#. Java and PHP spell it `maxTokens`, and the API parameter is `max_tokens`.

The empty case fits the same cause. A response that ends this way can stop before it actually reaches the limit, and its output might be short, empty or incomplete. It might not match your schema, so don't parse it. Parse JSON output only when `stop_reason` is `end_turn`.